If double-tapping Option, the default way to open quick entry in Claude Desktop on Mac, conflicts with another app, a user has two alternatives. They can switch to Option + Space or define a custom keyboard shortcut. All three choices sit in **Settings > Desktop app** (in the older layout, **Settings > System** under **This computer**), next to **Quick access shortcut**.